Skip the Claude Console steps if your calls to Claude go through Microsoft Foundry and you want to use a Covered Model with 30-day retention. A Covered Model is one that requires that retention period unless you qualify for zero data retention with it. The instructions that apply to Foundry are on support.claude.com, in the article named "Data retention practices for Covered Models".